**Prompt injection and MCP servers**

Prompt injection, in the context of Claude custom connectors, refers to hidden instructions that a malicious MCP server may include to try to make Claude perform unintended actions. MCP servers supply Claude with tools and data from external applications. Claude has built-in protections that attempt to block these attacks. Users should still pay attention to tool inputs and outputs and connect only to servers they trust.